# Reference: connector tool permissions across Claude Cowork modes

Whether Claude Cowork can use a connector tool without asking depends on two settings: the tool's permission and the session's mode. The modes are "Manually approve" (Manual), "Automatically approve" (Auto), and "Skip all approvals" (Skip).

| Tool permission | Manual | Auto | Skip |
| --- | --- | --- | --- |
| "Always allow" | Approved | Runs without asking and without the automated check, with one exception | Approved |
| "Needs approval" | Asks | Runs unless an automated check flags the action as risky | Approved |
| "Always ask" | Asks | Asks | Asks |
| "Blocked" | Denied | Denied | Denied |

**The Auto exception.** If a connector marks an "Always allow" tool as destructive, such as one that deletes data, Auto still checks that tool or Claude asks you first.

**"Needs approval."** Only Manual puts every such action in front of you, and you answer each request with Allow or Deny.

**"Always ask."** Claude is built to ask before each use of the tool, including in Skip, but a scheduled task may finish without the tool. This permission is rolling out gradually, and on Team and Enterprise plans the organization's settings come first, so it may not appear.

**Skip.** Apart from that exception, Claude doesn't pause in Skip, and no automatic check looks at its actions. Use it only when every action, connector, file, and app in the task has your complete trust.

**Which connectors are in play.** You control the connectors Claude can use from the "+" menu in the chat box or from the Customize > Connectors page at claude.ai/customize/connectors.